**One user question, three API round trips because of tool calls. Is all the reasoning in that turn billed as output each time?**

No, the accounting depends on which request produced the thinking. On the Claude API, thinking generated in the current request is billed as output and counts toward that request's `max_tokens`. Thinking from earlier requests of the same turn is billed as input and doesn't count toward `max_tokens`.

In your third round trip, then, the new thinking is output, while the blocks from the first and second round trips are input. All of it uses the context window. This also holds on a model like Claude Haiku 4.5, which keeps thinking for the turn in progress.